Members at an Enterprise-plan marketing agency ask their IT lead, Owen, whether someone changed the rules on checking results when Claude Tag tasks use a member's personal connectors. Owen wants evidence rather than recollections.

The Compliance API answers this through `ccr_agent_updated` records in `GET /v1/compliance/activities`. The `delegation_result_policy` field holds the Claude Code agent's review policy for those Claude Tag tasks after the update:

- "choice": each member chooses.
- "review": members review every result.
- "direct": reviewing every result is not offered.
- "default": the update removed the agent's own value.

Owners set this policy for the whole organization, on the organization-level agent, and it takes effect only on the Enterprise plan. The field is present only when the update included it, so Owen skips records without it and reads the `actor` on those that have it.